**A blank expiry date is not a bug**

The dashboard of a bike-shop repair assistant has a column for when each stored service manual goes away. For most manuals the column shows `None`, and the developer suspects that the upload lost some information.

Nothing was lost. In the Claude Platform Files API, expiry is optional and is requested with the `expires_in_seconds` upload parameter. A file uploaded without it has no expiry and persists until someone deletes it. In the Python SDK, using `client.files` with no beta header, such a file reports `expires_at` as `None`:

```python
from pathlib import Path

manual = client.files.upload(file=Path("service_manual.pdf"))
print(manual.expires_at)  # None
```

The dashboard can show that value as "kept until deleted". When a manual is retired, `client.files.delete(manual.id)` removes it at no charge. Calling `client.files` without the beta header requires SDK 0.124.0 or later.